**Decision guide: which parts of Claude Ship apply to an organization**

Claude Ship from Anthropic combines three things that carry a pull request through review, fix and approve until it is ready to merge. At launch on November 23, 2026, Code Review was generally available, while the agents PR Steward and Claude Approvals were in public beta. The conditions below date from that launch.

**If the organization has zero data retention, the HIPAA configuration, or customer-managed encryption keys,** the Claude Ship agents aren't available to it.

**If it has FERPA or Access Transparency settings,** the stated restriction concerns Claude Approvals, which it can't start.

**If it wants the tools on some repositories only,** Code Review and PR Steward are turned on by repository. An admin makes that choice in organization settings.

**If it expects its plan to cover the cost,** it should budget again. Anthropic bills the agents on tokens through usage credits, apart from the plan's included usage. Disabling usage credits later does not stop an agent that is already on.

**If a developer prefers to work from Claude Code,** the `/ship` command was announced as rolling out there. Once a change is finished, Claude opens the pull request and reviews it, then works on feedback and failing checks for as long as the developer's session stays open. Developers on native Windows should note that monitoring isn't available on that platform.